**What happens when a gateway disturbs server-side review in auto mode**

Denials with no verdict are what Claude Code's auto mode produces after cut-short or unreadable responses. Other LLM gateway problems can be absorbed for now: a stripped review beta value or `safeguards` field, missing `safeguard_results`, rewritten tool-use IDs, or a `400` naming the value or field. That safety net may already be absent from v2.1.319 in `ANTHROPIC_BASE_URL` sessions where a variable turns off feature-flag fetching, and in v2.1.345 or later it stops on February 16, 2027. The mechanism being retired is Claude Code's fallback to its own classifier requests.